**Claude Approvals: organization checks for an Owner or Claude Ship admin**

Claude Approvals, the GitHub check that reports who still has to approve a pull request, depends on settings in your Claude organization. If the check is missing, ask an Owner or Claude Ship admin to verify three things:

- Whether the organization qualifies for Approvals.
- Whether the Claude GitHub App can access the repository and is linked, on **Organization settings > Git providers** (claude.ai/admin-settings/source-control).
- Whether Approvals is turned off, in the **Approvals** column and the **Approve** row on **Organization settings > Claude Ship**.